**Writing our offboarding checklist. Revoking someone's Google Cloud permissions shuts down any Claude schedules they created, correct?**

It does not. On Claude Models on Google Cloud (Anthropic managed), a Managed Agents scheduled deployment (a beta feature that starts agent sessions on a cron schedule) continues to run after its creator's Google Cloud access has been revoked. Stopping it takes an explicit pause or archive, so give that its own line on the checklist. In the Python SDK:

```python
client.beta.deployments.pause(deployment.id)    # reversible with unpause
client.beta.deployments.archive(deployment.id)  # terminal
```

Pick one of the two. A paused deployment can be unpaused later, whereas an archived one has its schedule ended and cannot be modified again.